Product availability, on the Config page of Claude for Government, decides which products and features members get. An organization can, for example, turn Code in Claude Desktop off and save. To treat one directory group differently, the administrator chooses that group in the scope bar, which shows the level being edited, turns Code in Claude Desktop back on for the group, and saves. Choosing the organization again in the scope bar returns to organization-level editing.